The Rivet Event-Driven API Orchestrator guide, a use case in the partner-built Zoom plugin for Claude, warns of four key risks when a Node.js Zoom backend is built with Rivet. One is incorrect per-module endpoint port mapping. Another is an OAuth redirect/state mismatch. A third is a scope mismatch for endpoint calls, and the last is event payload drift across versions. The backend in question combines webhook event handling with Zoom REST API actions.